**Traffic to other hosts after Anthropic connections are off**

Some outbound traffic continues from Claude Desktop on third-party (3P) after its connections to Anthropic are disabled, because certain connections go to other hosts. Update checks made by the virtual machine that runs tasks are one example, since that machine performs them directly. Code sessions, the app's Claude Code sessions, also cause the app to reach certain hosts. An administrator who needs the names of those Code session hosts finds them in the Locked down profile.